**Q: My app sends several messages to an agent built on the Claude Agent SDK for TypeScript. When a reply or an error comes back, how do I tell which of my messages caused it?**

Read the `user_message_uuid` field. Version 0.3.246 of the Claude Agent SDK for TypeScript added it to error result messages and to the first assistant message or `stream_event` of each turn, linking a reply or a failure to the user message that triggered it. Version 0.3.260 also put it on `thinking_tokens` system messages, so thinking progress can be tied to the message that triggered the turn. The field is optional in both cases, so handle its absence. Version 0.3.265 later changed the placement: it is set on the first reply after each change of the message a turn is answering.